**What's the difference between `default_config` and `configs` on the `agent_toolset_20260401` entry?**

In a Claude Managed Agents `sessions.update()` call, `default_config` is where the agent toolset sets its permission policy. `configs` is a list of per-tool settings, each identified by `name`, where you can switch an individual tool off. This Python example sets the `auto` policy and disables both web tools:

```python
client.beta.sessions.update(
    session.id,
    agent={"tools": [{
        "type": "agent_toolset_20260401",
        "default_config": {"permission_policy": {"type": "auto"}},
        "configs": [
            {"name": "web_fetch", "enabled": False},
            {"name": "web_search", "enabled": False},
        ],
    }]},
)
```

The session must be `idle`. The array replaces the session's tools in full, so list any other tools it should keep. Omitting these two fields in a later update resets the policy to `always_allow` and turns the web tools back on.